**Design note: two-level dispatch for tool results in the Claude Messages API**

Our client parses the `content` array of each `POST /v1/messages` response. Five of the tool result blocks that it handles share a pattern: an outer block with a `type`, a `tool_use_id` and a `content` object, where `content` has its own `type`. We dispatch first on the outer type to pick the tool, then on the inner type to pick the shape.

| Outer `type` | Possible inner `content.type` |
|---|---|
| `web_fetch_tool_result` | `web_fetch_result`, `web_fetch_tool_result_error` |
| `code_execution_tool_result` | `code_execution_result`, `encrypted_code_execution_result`, `code_execution_tool_result_error` |
| `bash_code_execution_tool_result` | `bash_code_execution_result`, `bash_code_execution_tool_result_error` |
| `text_editor_code_execution_tool_result` | `text_editor_code_execution_view_result`, `text_editor_code_execution_create_result`, `text_editor_code_execution_str_replace_result`, `text_editor_code_execution_tool_result_error` |
| `tool_search_tool_result` | `tool_search_tool_search_result`, `tool_search_tool_result_error` |

We rejected a simple success-or-error flag because code execution has three shapes and the text editor has four.

We also rejected a shared accessor for the inner payload, since the same field name means different things. In `web_fetch_result`, `content` is a single `document` block, next to the fetched `url` and `retrieved_at`, an ISO 8601 timestamp or null. In `bash_code_execution_result`, `content` is an array of `bash_code_execution_output` blocks with a `file_id` each, next to `stdout`, `stderr` and the numeric `return_code`. A `tool_search_tool_search_result` has no inner `content` field and lists its `tool_reference` blocks under `tool_references`, each giving a `tool_name`.

The one shared path is error handling. All five inner error types carry an `error_code`, so a single function logs that code together with the outer block's `tool_use_id`.